**What survives an interrupt and what stops in a quiet sandbox**

Interrupting the agent, or letting a call time out, may leave a process still alive. A few minutes without any call to the sandbox may then stop that process, and an open script is no protection against this. Thread status won't reveal it either, since the process alone doesn't hold the thread in `running`. These are the rules for background processes that a call leaves behind in a cloud environment, under async tools in Claude Managed Agents (beta).